Finding a prompt typed in a different project is possible by default in Claude Code as of release 2.1.129, which restored the pre-2.1.124 behavior of searching every prompt across every project. A user who wants results from just the current project or session presses Ctrl+S. The feature in question is the history picker opened with Ctrl+R.